Named arguments such as `maxTokens: 1024` follow the calling convention of the Anthropic PHP SDK, which uses PHP named parameters to specify optional arguments. The rule is firm for one group: a parameter that has a default value must be set by name. A minimal Claude API request creates a client and labels each argument:

```php
$client = new Client();

$message = $client->messages->create(
    maxTokens: 1024,
    messages: [['role' => 'user', 'content' => 'Hello, Claude']],
    model: Model::CLAUDE_OPUS_5_6,
);
```